`GetAudioConnQuality` reports the local user's audio connection quality in the Zoom Meeting SDK for Windows. It is called on the meeting service and returns a `ConnectionQuality` enum value. An argument of `true` asks about the audio the local user is sending, while `false` asks about the audio being received. The Zoom plugin's service quality example states the requirement that at least 2 users must be actively sending audio.

```cpp
// Get quality of audio YOU ARE SENDING
ConnectionQuality sentQuality = meetingService->GetAudioConnQuality(true);

// Get quality of audio YOU ARE RECEIVING
ConnectionQuality receivedQuality = meetingService->GetAudioConnQuality(false);
```